A help-desk technician gets two tickets from staff who share one Claude Code shortcut file. In the first, Home and End do nothing in a list on a machine running v2.1.275. In the second, a custom paging key is ignored in the `/mcp` tool list on v2.1.281.

Both match older behavior of the `Select` keybinding actions. Before Claude Code v2.1.280, most lists other than list panels such as `/skills`, `/mcp` and `/tasks` ignored Home, End, and custom `select:first` and `select:last` bindings. Before v2.1.283, the `/mcp` tool list paged with fixed PageUp and PageDown keys regardless of the user's bindings.

The technician checks the installed version before editing `~/.claude/keybindings.json`. Moving the first machine to v2.1.280 or later and the second to v2.1.283 or later gets each one past the limit it hit.